Testers tell Hiroshi that video in his Windows webinar client stutters and sometimes tears. He chose to receive frames from the Zoom Video SDK and draw them himself, and he wants to know whether these symptoms come with that choice.

They can. The Zoom plugin's Windows Video SDK guide, in Anthropic's knowledge-work-plugins repository, calls this self-rendered path the Raw Data Pipe and names four disadvantages. It is CPU intensive, since YUV conversion can cause frame drops. Manual rendering may show artifacts such as tearing. It is complex, with more code to maintain. It also runs slower than the Canvas API, the alternative in which the SDK renders straight to the app's window. If Hiroshi's client only displays video and never inspects frames, the guide's default recommendation of the Canvas API applies to him.